**When a whole conversation is sent with a rating**

Anthropic gets the full current conversation, not just one reply, when feedback is given by rating a response in Claude Desktop or on claude.ai, and the purpose is future improvement of its products and safety models. The rule covers anyone who has used Claude Science with a personal account on Free, Pro, Max, or Ultra. It also covers such an account in a Team or Enterprise organization once an admin has enabled the **Rate chats** setting.